To catch problems fast and keep watch on experiments, a product manager can spend 15-30 minutes each week, possibly with the engineering lead, on five items. They are how the top-level North Star metric changed since the previous week, which key L1 metrics (health indicators such as activation or retention) moved notably, whether running experiments show statistically significant results, any unexpected spikes or drops, and anything that set off an alert. Whatever looks wrong gets investigated, and the rest is noted before moving on. The metrics-review skill in Anthropic's product-management plugin calls this the Weekly Metrics Check.